**What parts of a CKEditor 5 setup does the Claude plugin actually walk through? Just the install step?**

The CKEditor plugin for Claude covers the whole setup workflow for CKEditor 5, the rich-text editor, and installation is only the first part. It helps you choose how to install the editor, whether through npm, a CDN or a ZIP file. From there it helps pick an editor type, wire up the wrapper for your framework, configure editor plugins and toolbar items, and load the CSS. It also handles setting license keys, for the free edition under the GPL as well as for the premium edition.